`b.Content.Content`, on a `BashCodeExecutionToolResultBlock` named `b` in the Anthropic Go SDK, lists the files Claude wrote while using the code execution tool. Every entry carries one `FileID`. The outer `Content` is a union of result and error, so confirm its `Type` before iterating over the inner list.

```go
if b.Content.Type == "bash_code_execution_result" {
    for _, output := range b.Content.Content {
        fileIDs = append(fileIDs, output.FileID)
    }
}
```